The manager of a small hotel is putting together a presentation for event planners. He likes a muted look but needs two practical answers: what goes behind the content, and what dark color will stand out among the softer ones. He is working with Desert Rose, a theme in the theme-factory skill that Anthropic publishes in its GitHub repository anthropics/skills.

Two of the theme's four colors cover these needs, according to `skills/theme-factory/themes/desert-rose.md`. Sand, hex color code `#e8d5c4`, is listed for "Warm neutral backgrounds." Deep Burgundy, hex code `#5d2e46`, is listed as "Rich dark contrast." The manager therefore sets his slide backgrounds to `#e8d5c4` and turns to `#5d2e46` wherever he wants a dark element. The other two Desert Rose colors are Dusty Rose (`#d4a5a5`), the primary color, and Clay (`#b87d6d`), the accent.